"Which Claude teams do we have, and when did each last change?" A marketing agency wants its office chat bot to answer that on demand. For a Claude Enterprise organization, the bot calls the Admin API's `GET /v1/organizations/rbac_groups` with an Enterprise Admin API key that has the `read:rbac_groups` scope.

One call covers both kinds of group: those the enterprise made itself (`direct`) and those its identity provider manages (`scim`). Each `rbac_group` object in `data` has `id`, `name`, `source_type`, `role_ids`, `created_at` and `updated_at`, so the bot can print `name` beside `updated_at`. The response also carries `has_more` and `next_page`:

```json
{
  "data": [
    {
      "type": "rbac_group",
      "id": "rbac_group_01UvWxYzAbCdEfGhIjKlMn",
      "name": "Engineering",
      "source_type": "direct",
      "role_ids": ["rbac_role_01CdEfGhIjKlMnOpQrStUv"],
      "created_at": "2026-03-18T10:01:42Z",
      "updated_at": "2026-05-02T08:55:09Z"
    }
  ],
  "has_more": false,
  "next_page": null
}
```

Claude Console organizations can't use this endpoint.